Comparing two grading reports, a graduate student notices that one contains comments about his tests and the other does not. He wonders whether the shorter report is broken.

It is not. In the skill-creator plugin from Anthropic's anthropics/claude-plugins-official repository, `grading.json` is the grader agent's output, and its `eval_feedback` field is optional. The field holds improvement suggestions for the evals themselves and is present only when the grader identifies issues worth raising. When it appears, it contains `suggestions`, each with an `assertion` and a `reason`, and an `overall` comment. The schema's sample reads:

```json
"eval_feedback": {
  "suggestions": [
    {
      "assertion": "The output includes the name 'John Smith'",
      "reason": "A hallucinated document that mentions the name would also pass"
    }
  ],
  "overall": "Assertions check presence but not correctness."
}
```

Any script the student writes to read these reports has to allow for the field being absent.